# Self-test: organization settings for Claude web fetch and web search

These questions concern the **Capabilities** page of the Claude Console, where organization admins control the web fetch and web search tools.

**1. An admin turns web fetch off. A Messages API request still includes the web fetch tool. What comes back?**
A 400 error. Admins received this switch on October 20, 2026, and with it off, a Messages API request that includes the tool fails.

**2. The same switch is off, and an agent in a Claude Managed Agents session calls `web_fetch`. Who sees the failure?**
The agent does. In place of the 400 error, the call returns an error result to the agent.

**3. Can an admin restrict web fetch without disabling it?**
Yes. While web fetch is on, the same page accepts allowed or blocked domains for it.

**4. An agent's `web_fetch` tool names a domain in `allowed_domains`, but the organization's list blocks it. Is the URL fetched?**
No. Since October 20, 2026, a URL in Claude Managed Agents has had to pass the organization's list as well as the tool's `allowed_domains` or `blocked_domains` list.

**5. A permitted URL redirects to a domain that the organization blocks. Does the redirect escape the check?**
It does not. A URL reached by a redirect faces the same two lists.

**6. When did Claude Managed Agents sessions start honoring the organization's web search settings?**
In two steps: the **Allow web search** setting on October 6, 2026, and the web search domain restrictions on October 14, 2026.

**7. Which search results reach the agent?**
Only those allowed both by the organization's domain restrictions and by the `allowed_domains` or `blocked_domains` list on the agent's `web_search` tool.